**Making Claude-written mods reload as they change**

Having a session's mods load at the end of the turn, then reload after any turn that alters their code, is called hot reloading in Claude Code. Mods are plugins with event-handling functions, created with v2.1.287 or later. You enable the behavior by choosing "Turn them on" if Claude Code asks about the mods Claude writes, and the choice survives resuming the session. Declining doesn't block the mods for good, because after "Not now" they load unprompted when that session next starts.